**Three internal agent tools at Ramp, compared**

In "Building for the model that doesn't exist yet," an interview in Anthropic's series Office Hours with Boris Cherny, Ramp CTO Rahul Sengottuvelu and Staff Software Engineer Austin Ray described three agent systems that Ramp built for its own staff.

| Tool | Who it serves | What it is |
|---|---|---|
| Glass | Non-technical staff | Home base for daily interaction with the coding agent |
| Inspect | Anyone handing off builder work | Background agent, "basically a digital coworker" |
| On-call Assistant | Incident responders | Essentially an AI SRE (site reliability engineer) |

**Glass.** Ray said Ramp has believed from the beginning that everybody should have access to this power, but that people must be met where they are. Non-technical staff don't want to look at code, technical detail won't help them go faster, and some things need to be set up ahead of time.

**Inspect.** Sengottuvelu said Ramp has tried to give Inspect all the tools that a Ramp product engineer or designer would have, including GitHub, Linear, Slack, Datadog and Sentry. It runs on Modal in the background.

**On-call Assistant.** This tool has always run on Claude Code. It finds the root cause of incidents and puts up pull requests (PRs) with fixes. By Ray's account it was proved out locally first and then packaged to run in a container with safeguards and guardrails. It runs on every incident assigned to Ramp engineers, which includes customer support tickets that require an engineer and also system-level incidents, though Ray added, "We're working on it." Its root cause analysis appears in the Slack channel that Ramp has for every incident, where responders interact with it. At the time of the interview, Ray said, it had been running since late February or March.